Claude Mythos Preview was the model that Anthropic researchers used to find weaknesses in cryptographic algorithms. Anthropic reported this work in "Discovering cryptographic weaknesses with Claude," an article dated July 28, 2026. In an earlier article, dated April 7, 2026, Anthropic had described Claude Mythos Preview as "a model strikingly capable at computer security tasks."